Lena wrote a shell script that she runs each morning to summarize overnight server logs with `claude -p`. She is on the Max plan and would like the included monthly developer balance to pay for those runs.

The monthly API credits on Max, Ultra, and Team plans can do that under one condition. They cover `claude -p` and the Claude Agent SDK when you run them yourself with an API key from your linked Claude Console organization, because that usage is billed as Agent SDK usage. So Lena should run the script with a key from the organization she linked to her plan. Signed in with her Claude plan instead, she would draw from the plan's usage limits. Runs started by the Claude Code GitHub Action, an IDE extension, or the Claude desktop app aren't covered, even with `-p`.